**Q: I'm chasing an OAuth problem with a remote MCP server and would love to see what's actually inside my access token, then wipe everything and start fresh. Does the terminal Inspector do that?**

Yes, both are on the Auth tab of the MCP Inspector TUI, which you open with `a`. The tab shows the OAuth state for the selected HTTP or SSE server, including the decoded claims of the access token.

To start over, use the **Clear OAuth State** action by pressing `s` while the Auth pane is focused. Be aware that clearing the state also disconnects a live connection. The same tab has a **Use DPoP** toggle on `x`.